A freelance web developer named Tomasz wants his React components to update in the browser while he edits them, and he has found two similarly named packages. He is starting from the `frontend-scaffold-template` folder in anthropics/riv2025-long-horizon-coding-agent-demo, Anthropic's archived repository from the AWS re:Invent 2025 demo, which is no longer maintained.

The README of that React + TypeScript + Vite template names two official Vite plugins as currently available, and both provide Fast Refresh. They differ in the tool underneath:

- `@vitejs/plugin-react` uses Babel for Fast Refresh.
- `@vitejs/plugin-react-swc` uses SWC for Fast Refresh.

If Tomasz wants Babel, the plain `@vitejs/plugin-react` package is the match. If he wants SWC, he takes the package whose name ends in `-swc`.